A sales manager preparing for a trip to Paris wants to practise spoken conversations with Claude in French while keeping the app's menus in English for her daily work. Voice mode, in which Claude speaks and listens, fits this goal, because it has a language setting that is independent of the display language. To change it, she goes to Settings > General, finds Voice > Language, and chooses a language. That choice sets the language Claude speaks and listens to in voice mode. The "Language" section under the profile icon is a different control, used for the interface on web and desktop, and she can leave it set to English.